**Zoom MCP server: transports and URLs**

The hosted Zoom MCP server is Zoom's Model Context Protocol endpoint, and the Zoom plugin for Claude (partner-built, in anthropics/knowledge-work-plugins) lists two transports for reaching it. Streamable HTTP is the recommended one, while SSE is kept as the fallback.

| Transport | URL |
|---|---|
| Streamable HTTP (recommended) | `https://mcp-us.zoom.us/mcp/zoom/streamable` |
| SSE (fallback) | `https://mcp-us.zoom.us/mcp/zoom/sse` |

Both addresses share the `mcp-us.zoom.us` host and the `/mcp/zoom/` path, differing only in the final segment.